A developer whose remote MCP server will be used from claude.ai, from Claude Desktop, from Claude mobile, from Claude Code, or from Cowork works against one set of authentication requirements rather than five. The reason is that a single authentication infrastructure for connectors backs all of those Claude products. A rule such as needing a `401` response to start OAuth sign-in therefore applies whichever of them the user connects from.